Wei has two working pieces for a retail analytics chatbot: a search that finds relevant database columns, and a prompt builder that expects the full schema as a string. He needs to join them.

The `generate_prompt_with_rag` function in the Claude Cookbook's Text to SQL guide (September 23, 2024) does so in Python. RAG (Retrieval Augmented Generation) means sending Claude only the retrieved schema entries. The function takes up to 10 columns scoring at least 0.3 from `vectordb`, the guide's store of column embeddings, and formats one line per column. It passes those lines, in place of the full schema, to `generate_prompt_with_cot`, the guide's chain-of-thought prompt builder:

```python
def generate_prompt_with_rag(query):
    relevant_schema = vectordb.search(query, k=10, similarity_threshold=0.3)
    schema_info = "\n".join(
        [
            f"Table: {item['metadata']['table']}, Column: {item['metadata']['column']}, Type: {item['metadata']['type']}"
            for item in relevant_schema
        ]
    )
    return generate_prompt_with_cot(schema_info, query)
```